**Q: I've read plenty of audit reports full of vague adjectives. What numbers does the Claude Security plugin's Early Reachability Audit actually report, and who checks the findings behind them?**

The audit, stage 2 of the plugin's attack-surface-analysis skill, measures these results:

- entry points
- lines of code (LoC) before each boundary, both absolute and as % of core, with "core" defined
- items per boundary and intent class
- state-ordering findings by shape
- unintended-early and boundary-bookkeeping findings by boundary

Every finding must be confirmed by a clean agent, which is given the claim and its coordinates but never the auditor's trace or notes. Refuted and unresolved items are recorded separately and excluded from all counts.